Lena maintains a Claude Code plugin for her design-system team. Each time she changes the plugin's MCP server settings, she starts a whole session and digs through logs just to learn whether she mistyped an entry.

The `claude plugin validate` command gives her that answer without loading the plugin. She runs it in her shell, not at the Claude Code prompt, on the plugin directory. If a server entry in the plugin's `.mcp.json` fails the schema, the command reports it as an error. Left unfixed, that entry would cause Claude Code to drop the server and record `Invalid MCP server config for <server> in <path>` in the debug log.

The version matters. Before Claude Code v2.1.281, `claude plugin validate` didn't check `.mcp.json`, so a clean result on an older version says nothing about that file.